**Downloading a file with AWS credentials**

AWS credentials, and not a bearer token, authenticate the request below. It combines three things: SigV4 request signing for the chosen region and `aws-external-anthropic`, a header carrying the AWS session token, and a header naming the workspace. The region appears in both the host name and the signing string.

```bash
curl https://aws-external-anthropic.$AWS_REGION.api.aws/v1/files/$FILE_ID/content \
    -H 'anthropic-version: 2026-10-21' \
    --aws-sigv4 "aws:amz:$AWS_REGION:aws-external-anthropic" \
    --user "$AWS_ACCESS_KEY_ID:$AWS_SECRET_ACCESS_KEY" \
    -H "x-amz-security-token: $AWS_SESSION_TOKEN" \
    -H "anthropic-workspace-id: $ANTHROPIC_AWS_WORKSPACE_ID"
```

This is how Download File, from the beta Files API, is called on Claude Platform on AWS.